**The isolated workspace behind a Claude Tag thread**

The isolated workspace is where Claude Tag does its work for a Slack thread, and it is recycled after a period of inactivity. Recycling doesn't affect work that was pushed to a branch, opened as a pull request, or posted into the thread. Files kept only inside the workspace don't survive. When that happens, ask Claude to recreate them.